**Changing a very large file in Claude Code**

When a file is too big for Claude Code to overwrite or edit, a shell command is the way to change it, and you can ask Claude to run one. Two messages signal this case. An overwrite that runs into the size cap produces `The existing file is too large to overwrite (1GB limit)`, and an edit of an oversized file produces `File is too large to edit`.